**Lecture notes: why a PDF page reaches Claude twice**

One design choice explains both what Claude can answer about a PDF and what the PDF costs. On every active model, a PDF sent through the Claude API is handled in three stages.

1. *Extraction.* The system renders each page as an image, pulls out that page's text, and supplies the two side by side.
2. *Analysis.* Claude examines the text and the images, since it receives the document as a combination of both.
3. *Response.* Claude uses the PDF's contents in its answer if they are relevant, and it can draw on textual and visual material alike.

The first consequence concerns capability. Consider a 12-page municipal water report with a rainfall bar chart and a diagram of the pipe network. Claude receives a picture of each page, so a developer can ask for insights on the chart, the diagram and any other non-textual content. This ability relies on Claude's vision capabilities and shares the limitations of other vision tasks.

The second consequence concerns tokens, because both parts of a page are counted. Extracted text typically takes 1,500–3,000 tokens per page, depending on how dense the content is. The page image takes at most 1,568 visual tokens, a ceiling that is the same on every model because the API fits page images within the Standard resolution tier's limits. For the 12-page report, that means typically 18,000–36,000 text tokens and no more than 18,816 visual tokens.

Two quantities therefore drive a PDF's token count: the total text extracted and the number of pages. Those tokens are billed at standard API pricing, and the format carries no additional PDF fee.